The product owner of a travel itinerary planner built on Claude asked for faster responses and stated the quality level that the app must keep. An engineer running an eval hill-climb (repeated rounds of changing the app and rerunning a fixed eval) is about to judge a faster configuration by the loop's usual test: whether its score is within noise of baseline.

For a latency goal that is the wrong test. The quality bar is the one that the owner set for the latency work. "Within noise of baseline" and the latency bar coincide only when the user gave no bar at all, and here one was given. The engineer checks the faster configuration against the stated level. Two other parts of the latency work also carry over into the loop: the tasks that it set aside and its final re-run.